**`notifications/events/list_changed` in the MCP Events extension**

`notifications/events/list_changed` is the notification a Model Context Protocol (MCP) server sends when its catalog of event types changes at runtime. It belongs to the Events extension (SEP-3415, status Final, created 2026-10-05), which lets clients subscribe to things happening in upstream systems. Two kinds of change trigger it: the set of available event types changes, or a type's descriptor changes, meaning its `description`, `delivery`, `inputSchema` or `payloadSchema`. It is sent by servers that declared `listChanged: true` in the extension's settings:

```jsonc
"extensions": {
  "io.modelcontextprotocol/events": {
    "listChanged": true,
  },
},
```